# Briefing: UI-thread handling when moving a Zoom Video SDK app from WinForms to WPF

**Starting point.** The WinForms sample in the Zoom plugin's Video SDK Windows guide (Anthropic's knowledge-work-plugins repository) is `videosdk-windows-dotnet-desktop-framework-quickstart`. Its C# app, `ZoomVideoSDK.WinForms`, starts in `Program.cs`, keeps UI and event handlers in `MainForm.cs`, and has a high-level C# wrapper in `ZoomSDKInterop.cs`. A second project, `ZoomVideoSDK.Wrapper`, is the C++/CLI bridge to the native SDK, with the managed class defined in `ZoomSDKManager.h` and the native-to-managed bridge in `ZoomSDKManager.cpp`.

**What changes.** Video frames must be marshalled, meaning handed over to the UI thread, before display. WinForms does this with `InvokeRequired` plus `BeginInvoke`. The WPF counterparts are `Dispatcher.CheckAccess()` and `Dispatcher.BeginInvoke`.

**The WPF handler**, in `MainWindow.xaml.cs`:

```csharp
private void OnPreviewVideoReceived(object sender, VideoFrameEventArgs e) {
    if (!Dispatcher.CheckAccess()) {
        Dispatcher.BeginInvoke(new Action<object, VideoFrameEventArgs>(OnPreviewVideoReceived), sender, e);
        return;
    }

    // Frame throttling (~30fps)
    if (DateTime.Now - _lastPreviewVideoUpdate < _videoUpdateInterval) return;
    _lastPreviewVideoUpdate = DateTime.Now;

    if (e.Frame != null) {
        SelfVideoImage.Source = e.Frame;  // WPF Image control
    }
}
```

**Points to note.** The sense of the test is reversed between the frameworks: the WinForms handler re-dispatches when `InvokeRequired` is true, whereas this one re-dispatches itself and returns when `CheckAccess()` is false. The throttle runs next and holds display to roughly 30 frames per second, skipping a frame when less than `_videoUpdateInterval` has passed since the last update and recording a new timestamp otherwise. Only a non-null frame is assigned to `SelfVideoImage.Source`.